The `build-zoom-team-chat-app` skill in the Zoom plugin for Claude groups four of its examples under the heading "Interactive Features (Chatbot API)". Button Actions shows how to handle button clicks. Form Submissions covers processing form data. Slash Commands is about creating custom commands, and Dropdown Selects deals with channel/member pickers. All four are classed with the Zoom Chatbot API, the integration type that sends messages under a bot identity.